An engineering manager wants to tell Claude Code about her company's repos and services without giving up what it ships with. Her first idea was to copy the built-in entries into her settings by hand and append her own.

There is a shorter way. `autoMode.environment` is the list that tells the auto mode classifier, which reviews tool calls in place of routine permission prompts, what infrastructure is trusted. Including the literal string `"$defaults"` anywhere in that array adds her entries alongside the default ones:

```json
{
  "autoMode": {
    "environment": [
      "$defaults",
      "Source control: github.example.com/acme-corp and all repos under it",
      "Trusted cloud buckets: s3://acme-build-artifacts, gs://acme-ml-datasets",
      "Trusted internal domains: *.corp.example.com, api.internal.example.com",
      "Key internal services: Jenkins at ci.example.com, Artifactory at artifacts.example.com"
    ]
  }
}
```

The string appears first here, but any position in the array works. The block belongs in `~/.claude/settings.json` or managed settings, or it can be passed inline through the `--settings` flag or the Agent SDK.